For an afternoon, a developer at a real estate analytics startup searches for an endpoint that lists the folder where her agent writes market reports. She runs self-hosted Claude Managed Agents on Docker Compose and expects to fetch files by path.

She won't find one. An agent keeps its files in its sandbox's working directory, which is `/workspace` on Kubernetes and Docker Compose, and no API serves that directory. How files move depends on what runs the sandboxes.

On Kubernetes or Docker Compose, Git repositories attached to the session bring files in, and the agent uploads files or runs `git push` to send them out. The Files API can also attach files and download outputs there. With a worker you start, you write to and read from the working directory yourself. With a container you start per session, you mount a staged directory and collect files after it exits.